**`StorefrontBackend` and `MerchantBackend`**

`StorefrontBackend` and `MerchantBackend` are the two abstract backend classes in anthropics/commerce-agents, one for each role. A deployment of a shopping agent implements `StorefrontBackend` (`shopping_agent/backend.py`), and a deployment of a merchant agent implements `MerchantBackend` (`merchant_agent/backend.py`). The implemented class is the only thing that reaches the deployment's systems. Whatever a backend method returns is fenced before the model reads it.